`ZoomVideo.checkSystemRequirements()` is the browser compatibility check in the Zoom Video SDK for Web. It is a static method on the `ZoomVideo` module and returns a `MediaCompatibility` object with three booleans: `audio` for audio support, `video` for video support and `screen` for screen share support. The Zoom plugin for Claude documents the interface in its video-sdk reference as follows.

```typescript
interface MediaCompatibility {
  audio: boolean;   // Audio support
  video: boolean;   // Video support
  screen: boolean;  // Screen share support
}
```